Messages sometimes reach a Claude Code session from another agent: a teammate or subagent running in-process, or a different Claude Code session belonging to the same user (a cross-session peer). The TypeScript Agent SDK labels these with an `origin` whose `kind` is `"peer"`, one arm of `SDKMessageOrigin`, and the desktop app declares that kind when relaying between sessions. An application forwarding agent output itself should avoid `peer` and use two flags on the message:

```typescript
{ isSynthetic: true, client_composed: true }
```